Two departments at a publishing house now log in to Claude through one shared company login, each with its own organization. Priya runs a small pilot in one of them and worries that the shared login forces her to copy the other department's open enrollment.

It doesn't. Claude organizations that share single sign-on, such as an existing organization and a new one created for the Enterprise Admin Console (Anthropic's hosted console for Claude Desktop 3P configuration), still keep two choices separate. For each organization, administrators decide how people join it and which identity provider groups it uses.

Priya can keep the default **Invite only** setting for her pilot, so only invited people can join. An organization doing a wider rollout can let people join at first sign-in or sync them from the directory, using JIT or SCIM provisioning.